**My client waits for `session.status_idle` before it handles custom tool calls. With subagents it sometimes sits there for ages. Isn't idle the signal to act?**

In a Claude Managed Agents (beta) multiagent session, that signal can come late. The session's status aggregates all of its threads, and it goes `idle` only when no thread is `running`. If one subagent calls your custom tool while others keep working, `session.status_idle` can arrive long after that call. You don't have to wait for it. The subagent's `agent.custom_tool_use` event is cross-posted to the primary thread, which is the session-level event stream, and you can act on each call's outcome as soon as that event arrives.